`null` is the value that clears a key set with `applyFlagSettings()` in the TypeScript Agent SDK (streaming input mode only). `undefined` has no effect, since JSON serialization drops it. Most cleared keys fall back first to a value from the `settings` option of `query()` at startup, then to lower-precedence sources. `model` differs: clearing it resets to Claude Code's default model, even when a settings file sets `model`. `effortLevel`, `agent` and `ultracode` also reset session state instead of falling back.

```typescript
// q is the Query object returned by query()
await q.applyFlagSettings({ model: null });
```